Neurology, cardiology and infectious disease were among the specialties gaining AI-assisted chart preparation when Anthropic's case study was written, while customer experience centers, revenue cycle operations and supply chain management were named as future applications. An automation agent built with Anthropic technology was in development to streamline the workflow, and Claude Code was being explored for software development practices. These were Banner Health's next steps and plans around its Claude-powered platform, BannerWise.